**Troubleshooting Get Project Usage: rejected dimensions, missing fields and null names**

These entries apply to the Claude API's beta endpoint `GET /v1/organizations/analytics/projects`, available on a Claude Enterprise plan with a `read:analytics` key.

**A request with `group_by[]=product` or `filter[]=product:claude_code` returns 400.**
Although rows return `product`, it is not a dimension on this endpoint, and an unsupported dimension produces a 400. Grouping accepts `rbac_group_id` and `user_id`; filtering accepts `project_id`, `rbac_group_id` and `user_id`. Fetch the rows and separate them by product in your own code.

**Some rows have no `product` key.**
The endpoint leaves the field out when it does not know the product. Where it is present, expect `claude_code` or `chat_cowork_unified` (Chat and Cowork unified). A parser should also tolerate unfamiliar strings, because further values may be added.

**Rows have no top-level `user_id`.**
The request did not group by member. Add `group_by[]=user_id`, and rows will carry a tagged user identifier such as `user_...`. Grouping is the only condition under which the field is present. The `user_id` nested in `created_by` is a different field that describes the project's creator.

**`rbac_group_name` is null while `rbac_group_id` has a value.**
The display name of an RBAC group accompanies the ID when name resolution is available. It is null in two cases: the group has been deleted, or its name could not be resolved. The row is still usable, since `rbac_group_id` remains the stable key for the group. A report can show the ID in place of the missing name.